**Why the Claude Office add-in may still send an old Foundry API key**

A stored Microsoft Foundry API key can keep going out with a user's requests even after the admin has reconfigured Claude for Microsoft 365 to use Entra ID tokens. This happens when the user connected with the key before the change. Their earlier connection stays in place until they log out, which is the step that ends it after a move to keyless sign-in.